**Got a 400 while clearing out members**

*I'm looping over our organization's users and deleting them through the Claude API. One call came back as a 400. Did I malform the request?*

Check the error code before blaming the request format. The beta Remove User endpoint, `DELETE /v1/organizations/users/{user_id}`, has an endpoint-specific error named `cannot_remove_last_member`, and HTTP 400 is the status it arrives with. To see whether that is what you hit, look at `error.details.error_code` in the response body, where the endpoint reports its own codes. If the field doesn't hold `cannot_remove_last_member`, remember that this method, like any other in the Claude API, can also return the general HTTP errors.